Getting a file from a Slack message into a Claude Managed Agents session takes two transfers in the Claude Cookbook's Python data analyst bot. The download is a GET request to the attachment's `url_private`, sent with an `Authorization: Bearer <bot token>` header. The upload sends a tuple of file name, bytes and MIME type to the Anthropic Files API, using `text/csv` when Slack supplies no `mimetype`. That second transfer, where `resp` is the download response, is the beta call below:

```python
uploaded = client.beta.files.upload(
    file=(slack_file["name"], io.BytesIO(resp.content), mime)
)
```